Paying $20 per member per month with annual billing, or $25 per member per month with monthly billing, gets a US customer a Standard seat on the Claude Team plan. Applicable taxes are not part of those amounts. Customers elsewhere may see different pricing, currency and tax handling, so claude.ai/upgrade is the place to check what applies locally. Anthropic can change its prices and plans at its discretion.